An aquarium's education team wants an agent to write signage for a new jellyfish tank. Their developer drafts a request with one line naming the job, no criteria for judging it, and a generous allowance of 50 rounds.

Claude Managed Agents (in beta, header `managed-agents-2026-04-01`) takes such a job as a `user.define_outcome` event, and the draft has two problems. The `rubric`, which holds the grading criteria, is required and cannot be dropped. The 50 is also out of range, because `max_iterations` tops out at 20.

That second field is optional. Leaving it out gives the default of 3, so the smallest valid version needs no number at all:

```json
{
  "type": "user.define_outcome",
  "description": "Write signage for the jellyfish tank",
  "rubric": { "type": "text", "content": "Under 60 words per sign; names each species." }
}
```

Adding `"max_iterations": 20` requests the most rounds allowed.